**Requiring claude.ai logins from a listed organization**

An administrator who wants Claude Code to accept claude.ai account logins only from particular Anthropic organizations lists those organizations' UUIDs in a managed source. Putting the same entry in `~/.claude/settings.json`, `.claude/settings.json`, or `.claude/settings.local.json` is permitted but doesn't enforce anything: from those non-managed files Claude Code never verifies which organization a login belongs to, though one UUID there gets pre-selected at login. The key used in both cases is `forceLoginOrgUUID`.